**Deciding what belongs in an MCP server's prompt set**

Suppose a developer is considering adding reusable instructions to a Model Context Protocol (MCP) server that works with documents. Instructions for rewriting a document in Markdown fit that server's purpose, so relevance is satisfied. The developer should also evaluate the wording and test it well before exposing it to clients. Relevance to the server's overall purpose, high quality and thorough testing are the expectations for any MCP prompt, the server feature that defines user and assistant messages for a client.